**Why an allow rule or hook doesn't clear `rm -rf ~` in Claude Code**

Suppose you have an allow rule that matches a deletion command, or a `PreToolUse` hook that answers `"allow"`, and Claude runs `rm -rf ~`. Neither one approves the command, and switching to a permission mode that skips other prompts doesn't give them that power. The session's permission mode determines the outcome instead. Claude Code calls this case a critical-path removal: any `rm` or `rmdir` whose target it recognizes as a protected directory, such as your home directory, the working directory, or the filesystem root.